**Async tools change when to answer a call**

Async tools allow the agent in a Claude Managed Agents (beta) session to proceed while a tool call awaits your answer. As a result, the `session.status_idle` event with a `requires_action` stop reason might come much later, or not at all. Respond to each call at the moment its own event arrives: `user.tool_confirmation` if `evaluated_permission` is `ask`, and `user.custom_tool_result` for an allowed custom tool. Since more than one idle event can list a single call, execute each call just once.